The marketing team asked Priya, the Owner of her company's Claude organization, to swap a tool that Claude uses in their Slack channel. She suspects the sales channels share the same set of tools and doesn't want to break their work.

What she is about to edit is a Claude Tag access bundle, a package of access for Claude in Slack that attaches to the organization, a workspace, or a channel. Clicking the bundle opens a page with three parts. `What's in it` lists the connections (shown as connectors), repositories, domains, and plugins, each added with `Add`. `Where it applies` lists every place the bundle reaches. `Instructions` holds text that rides along wherever the bundle applies.

Priya should read `Where it applies` before editing a shared bundle, since it will show whether the sales channels use it. Claude Tag requires a Team or Enterprise plan.